**An absent `thinking` field: the default for each Claude model**

The `thinking` field is optional on a Claude Messages API request, and the model determines what happens without it. Six models keep thinking off: Claude Opus 4.8, Opus 4.7, Opus 4.6, Sonnet 4.6, Opus 4.5 and Haiku 4.5. Fourteen fall back to adaptive thinking, in which Claude determines whether and how much to think: Claude Fable 5.2, Fable 5.1, Fable 5, Mythos 5.2, Mythos 5.1, Mythos 5, Mythos Preview, Opus 5.6, Opus 5.5, Opus 5, Sonnet 5.6, Sonnet 5.5, Sonnet 5 and Haiku 5.5.